Dario runs training for a regional logistics firm. His dispatchers, accountants and warehouse leads learn at different speeds, and he wonders whether AI lessons will ever adapt to each person and respond to what they do.

Anthropic addressed this in its August 20, 2026 post about Claude Academy, its educational offering for learning to use AI. It said it anticipates that new opportunities for personalized and interactive learning will emerge as Claude becomes more capable. The expectation is tied to that condition, and it is a forecast by Anthropic, so Dario should not read it as a description of features already delivered.

The post also says who is meant to influence the direction. Anthropic wrote that it is "excited to partner with our users to shape the future of Claude Academy." If Dario's teams take its courses, they are among the users Anthropic said it wants to work with.